"Who can give me credentials for this, and do they expire when I rotate off the project?" asks a developer building a nightly add-on sync for a catering company on Claude Enterprise.

The sync calls the Plugins API, which authenticates requests with an Enterprise Admin API key. The organization's primary owner creates that key in claude.ai, on the **API** page under **Organization settings**, so the developer's request goes to that person.

The key is tied to the organization and not to an individual. It keeps working after the person who created it leaves, so staff changes do not interrupt the nightly job. It must not be shared or checked into source control. The developer can keep it out of the repository by supplying it through the `ANTHROPIC_API_KEY` environment variable, which is where Anthropic's Plugins API examples read it from.